Anthropic's mcp-tunnels plugin, which connects Claude to a private MCP server, has four requirements. It needs Docker and Docker Compose, OpenSSL 1.1.1 or newer, and a Claude Console role that can manage MCP tunnels. It also needs outbound access to `api.anthropic.com:443` and to the tunnel edge on port 7844, TCP/UDP. No inbound ports are opened.